**I'm modeling costs for long prompts with Claude fast mode. How does pricing treat inputs past 200k tokens, and where do caching and data residency fit in?**

Fast mode (`speed: "fast"`) is priced as a multiplier on standard rates, and that pricing covers the full context window. Requests with more than 200k input tokens are included. Claude Opus 5.5 in fast mode, for example, is listed at $8 USD per million input tokens and $40 USD per million output tokens.

Two other adjustments stack above that. Prompt caching multipliers are applied on top of the fast mode price, and so is the data residency multiplier. In your model, start from the fast mode rate for the model, then apply whichever of those multipliers your request involves.